The `tools` list of Field monitor, a Claude Managed Agents template, contains two entries. The first is `type: agent_toolset_20260401`. The second is `type: mcp_toolset`, whose `mcp_server_name: notion` repeats the `name` given to the Notion MCP server under `mcp_servers` in the same `agent.md` frontmatter.

```yaml
mcp_servers:
  - name: notion
    type: url
    url: https://mcp.notion.com/mcp
tools:
  - type: agent_toolset_20260401
  - type: mcp_toolset
    mcp_server_name: notion
```